# Troubleshooting: a Claude Code marketplace plugin fails to install or update

These cases concern plugin entries in a marketplace's `marketplace.json`. A `command` source runs a local tool that reports a plugin directory; an `npm` source fetches a package.

**The command works in my project terminal but not during install.** Claude Code launches it from your home directory, through `sh` on most systems and `cmd.exe` on Windows. Name the tool by absolute path or put it on `PATH`.

**The command runs, yet the install fails.** Look at stdout. An extra log line or a relative path breaks the requirement of one line holding one absolute path. Exiting non-zero or outlasting `timeout` also fails. The plugin has to be complete when the command exits. A path that differs from the previous run is allowed and isn't the cause.

**The path is right, but the directory is refused.** Claude Code rejects four kinds of printed directory:

- One whose top level lacks plugin content, such as a `.claude-plugin/`, `skills/`, `commands/`, `agents/`, or `hooks/` directory.
- The directory where Claude Code was started, or any parent of it.
- A UNC network path, on Windows.
- In copy mode, the default, one that exceeds 256 MiB or holds more than 20,000 entries.

**An `npm` source refuses my `https` tarball link.** Check the host. Tarball links on github.com, gist.github.com, gitlab.com, bitbucket.org, and git.sr.ht are all turned away, GitHub release downloads included. Only a GitLab npm registry link under `gitlab.com/api/v4/` escapes that host rule.